**Where does the output limit go on a Rust streaming call?**

*Claude API, Rust SDK, streaming. Want long output. Where do I set the cap?*

Set it on the params, before you hand them to `create_stream`. The output limit is `max_tokens`, and you rebind `params` to the result of the call:

```rust
let params = params.max_tokens(64000);
let mut stream = client.messages().create_stream(params).accumulate().await?;
```

The first line produces params carrying a limit of 64000 tokens, and the second starts the streaming request with them. A value that large belongs on a streamed request: above 21,333, the non-streaming `create()` fails before sending when the default timeout is in effect. From there, read events with `stream.try_next().await?` or go straight to `stream.final_message().await?` for the complete message.